**Worked Example: A Baseline at Work During a Compromise**

This hypothetical case applies Anthropic's Zero Trust for AI agents guide to an agent whose normal behavior an organization has already captured as a baseline.

*The deviation.* A malicious actor compromises the agent, which begins making requests unlike its usual ones. The requests can be recognized as abnormal only because the baseline exists. The guide says anomaly detection depends directly on baselines: with no clear picture of normal behavior there is no reference point, and the stronger the baseline, the better detection tells a genuine threat from routine variation.

*The access check.* The baseline also serves as a behavioral attribute for ABAC (attribute-based access control). Requests outside the established patterns can therefore be flagged or restricted.

*The response.* Under manual handling, the compromised agent would continue operating during the delay. Automated response acts immediately, with measures ranging from session termination to credential revocation at machine speed. Because baselines, anomaly detection and automated response are combined, the deviation can trigger automatic privilege reduction or a full shutdown before damage occurs. Which reaction applies is the organization's to define, and the guide says it should be appropriate for the risk and designed for minimal operational impact.

*The recovery.* The captured baseline is a recovery point, so the team restores the agent to a known good state instead of rebuilding it from scratch. The same restoration would be available if a configuration change had degraded the agent's performance.